**Q: How long between the Terraform apply and testing our Claude bucket, and why wait at all?**

Wait 10 minutes. The Terraform file `customer-bucket-setup-gcs.tf` grants Anthropic's accounts access to your Google Cloud bucket for customer-owned storage in Enterprise Frontier Safeguards (beta), and those grants need that long after the apply to take effect.

What you do next depends on your setup method. In the Claude Console, click **Test setup** and wait until it shows **Ready**. With the Admin API, send the request that activates the bucket, which asks Anthropic to check your setup. Either way, hold off until the 10 minutes have passed.